A `WithOptions` modifier in the Anthropic C# SDK v13 (Claude API version `2026-10-21`) has two possible effects on credentials. If it passes one, that credential replaces the client's own regardless of kind, so `AuthToken = token` works without `ApiKey = null` beside it. If it passes none, the copy keeps the original client's credential, `BaseUrl` and `ExtraHeaders`, even when the modifier returns new `ClientOptions`. Cloud platform client releases that depend on v13 are an exception: they ignore an `ApiKey` or `AuthToken` set this way.